The single agent loop kit from Anthropic ships four scripts in `skill/scripts/`. `coupling_map.py` works from a trace export and shows which subagents carry the traffic and which run together. `compare.py` puts two eval runs side by side on task completion, latency, model calls, tokens and cost. `chain_coverage.py` checks that the eval has a task for every chain of subagents production uses, so a dropped handoff cannot go unseen. `estimate.py` gives a token estimate for the next eval run from one already measured, and afterwards shows the estimate next to the actual.